**Q: The short Operations page gets pasted into the chat reply so I can skim it, yes?**

No, it stays a file. In the Claude for Manufacturing plugin, morning-plant-pulse produces a short Operations page, separate from the Operations Command Center dashboard, and it is never pasted into the reply. The reply names the file's path and gives the page's decisions, one line each, above the run's last line. The page is rendered by a script, `render_short.py`. Where code execution is unavailable there is no short page, and the reply says so in one line.